Twenty cents per million cached tokens is the read price that two different calculations produce: 5% of the $4 base input price of Claude Opus 5.6, and 2.5% of the $8 base input price of Claude Fable 5.2. On Claude Opus 4.5, 10% of $5 gives $0.50. The percentages differ because the prompt cache read rate depends on the model. The 5% rate also applies to Claude Opus 5.5, Sonnet 5.6 and Sonnet 5.5, and the 2.5% rate to Claude Mythos 5.2, Fable 5.1 and Mythos 5.1.